Greenhouse sensors need about 15 minutes to settle after each adjustment, so a climate-control agent pauses that long between steps. Its developer lengthened the cache lifetime in one place, the request-level setting, and left the tag on the system prompt untouched.

That edit is a Claude API prompt caching pitfall. The explicit `cache_control` marker on the system prefix and the top-level `cache_control` field (automatic caching, where available) each default to a 5-minute TTL. Changing only the top-level field puts a 1-hour entry after a 5-minute one, breaking the rule that longer TTLs come first. The setting belongs in both places:

```json
{
  "cache_control": {"type": "ephemeral", "ttl": "1h"},
  "system": [
    {"type": "text", "text": "<control rules>", "cache_control": {"type": "ephemeral", "ttl": "1h"}}
  ],
  "messages": [...]
}
```

On Claude Fable 5.2 and Claude Fable 5.1, a `max_tokens: 0` keep-alive request on the 5-minute TTL is usually cheaper than the 1-hour TTL.